**Inherited a repo with an agent definition file and a `claude-lock.json`. How am I supposed to change this Claude Managed Agents agent?**

Edit the file and re-run `ant apply`. That repo defines the agent as a version-controlled file, and `ant apply`, a command of the `ant` CLI, syncs it. The agent's ID is recorded in `claude-lock.json`, so each run can load the ID and call `sessions.create()` without creating anything new.

Avoid calling `POST /v1/agents/{id}` on this agent directly. That endpoint is the normal way to update an agent in Managed Agents (beta), but an update made outside the files makes the next `ant apply` refuse to run. A change to the agent bumps its version, and sessions already running keep the version they pinned.